**Can Claude tweak a plugin for me? A friend mentioned an edit option, but I don't see it on the plugin my company provides.**

Your friend means **Edit with Claude**. In claude.ai or the Claude desktop app, open a plugin from your plugins list, open its menu, and select **Edit with Claude** if the menu offers it. A conversation then opens with a prompt about changing that plugin.

The option isn't in every plugin's menu. In particular, **Edit with Claude** doesn't appear for plugins that come from your organization's own marketplaces (the sources your organization's plugins are added from). If your company's plugin comes from one of those, that explains why the item is missing for you.